**Q: We've attached a pile of skills to Claude in Slack and I have no idea which ones earn their keep. Any way to see what's being used?**

Claude Tag analytics has a view for this. The Claude Code 2.1.311 release of October 26, 2026 added a Skills view there, covering the skills attached to Claude Tag, the Claude that works in your Slack channels. It shows how often Claude runs each attached skill in Slack channels, and it also shows which skills go unused, which answers your question about dead weight. The same release added Usage links in admin settings alongside the new view.